During live auctions, a bidding platform's agent drafts lot descriptions while the auctioneer waits. The developer has already trimmed the system prompt to shorten the wait and wonders whether a setting exists for it. The agent is saved in Claude Managed Agents with `model` as the bare string `"claude-opus-5-5"`.

Fast mode is the option to try. It is set with the `speed` key, which lives in the object form of the agent's `model` field, so the string becomes an object:

```json
{
  "name": "Lot describer",
  "model": {"id": "claude-opus-5-5", "speed": "fast"}
}
```

This applies only on a model that has fast mode, so `speed` should not be copied blindly onto agents that use other models. The same object also holds `effort` and `inference_geo`. A per-session `model` override replaces the whole object, so an override that wants fast mode includes `speed` itself.